A Claude user who wants to look over infrastructure on IONOS CLOUD, or to manage that infrastructure, can find a plugin for the task in the Claude marketplace. The work is done via MCP, and both inspection and management are named in the listing's description. That plugin is called IONOS Cloud MCP, and its marketplace address is claude.com/marketplace/plugins/ionoscloud-mcp.